A research agent that compiles market reports has two kinds of short-lived text to pass along. Sometimes the application wants to nudge Claude for a single turn, for example to wrap up soon. Sometimes the analyst types "skip the European figures" while Claude is still working through tool calls. The developer currently inserts both into the history and strips them out later.

On Claude API models with preserved thinking, such as Claude Sonnet 5.5, changing earlier messages can invalidate the thinking after them and lead to a 400 error. Each case has its own route.

A reminder meant for one turn is sent as a system message that clears itself, which replaces the home-made removal step. Words that the user types during a tool loop, the cycle of Claude's tool calls and their results, are added to the user message.